The shape of a setting in a Claude Tag API request isn't always the shape that Terraform expects. Settings that the API models as objects, `guest_policy` among them, are written in another form in the Anthropic provider's resources. When moving Claude Tag configuration (a beta, for Claude Enterprise organizations only) from direct API calls into Terraform, look up the arguments and attributes of each resource in the `anthropics/anthropic` provider documentation on the Terraform Registry.